Gareth works on a Mac at the office and a Windows laptop at home. At the office, Claude Code clicks through his app from the terminal. At home he types `/mcp` and can't find the entry he used to turn that on.

The capability is computer use, and its platforms depend on where it runs. The Claude Code CLI supports it on macOS only (14 or later), where it is switched on by enabling `computer-use` in `/mcp`, for Pro, Max and Ultra plans, or in public beta for Team and Enterprise. The Desktop app supports both macOS and Windows and turns it on with a toggle in Settings. On his Windows laptop, Gareth should use the Desktop app.

One more difference concerns apps hidden while Claude works. Auto-unhide, which brings them back, is an optional toggle in the Desktop app and always on in the CLI.